**Q: Staring at a response from the Claude Compliance API's local sessions list, I see several IDs. How can I tell which kind is which?**

Three of them carry a prefix in the response of `GET /v1/compliance/apps/sessions/local`:

- The session `id` starts with `clls_`.
- The `workspace_id` starts with `wrkspc_`, as in `wrkspc_01SvYKoWVRVHoEbwESNvzYdR`.
- The `user.id` starts with `user_`, as in `user_01GpKpLmNoPqRsTuVwXyZaBc`.

The exception is `organization_uuid`, a plain UUID such as `9a1e0000-0000-0000-0000-000000000000` that identifies the child organization the session belongs to.

Prefixes help when reading output, but treat the session `id` as an opaque string, because its format may change without notice. Also expect `workspace_id` to be null for sessions not attributed to a workspace; `user.id` is always set.